The simplified initialization signature below appears in some Zoom Contact Center documentation:

```
service.init("EntryId")
```

The contact-center samples validation in the partner-built Zoom plugin for Claude flags it as a drift signal, meaning a place where documents disagree with one another. Current references instead emphasize item-based initialization, in which the service is initialized with an item, such as the `ZoomCCItem` used in the confirmed Android lifecycle.